# Identity and access in Claude for Government

A Claude for Government deployment is a tenant that contains one or more organizations. The tenant administrators who run it use the Identity and access page to connect the deployment to their agency's identity provider and to control which organization each person belongs to. The page is where they verify domains, connect single sign-on and SCIM, and write routing rules, which place people in organizations. These settings are configured once at the tenant level, and every organization in the tenant shares them.

The email domain is what links a person to a tenant. Claude for Government looks at the domain of a user's email address to route that user to the right tenant. Members therefore cannot sign in until at least one domain has been verified.

Authentication itself happens at the agency's identity provider, such as Microsoft Entra, Okta or ADFS. The provider has to support either SAML 2.0 or OpenID Connect (OIDC). Connecting it takes work on both sides. The administrator first registers Claude for Government as an application in the identity provider and then enters the provider's connection details on the Identity and access page.

Two situations are outside a tenant administrator's control. Sign-in is disabled for everyone while Anthropic is still finishing the initial setup of the tenant, and it is also disabled if Anthropic has deactivated the tenant. In both cases only Anthropic can change the state. An agency can tell that initial setup is complete when a tenant administrator is able to sign in.